**Q: I write a report to `/tmp/report.md` in my Python tool handler and put `file:///tmp/report.md` in the resource block's `uri`. The SDK loads the file from there, right?**

No. In the Claude Agent SDK, `resource.uri` only identifies the content. It isn't a path that the SDK opens, even when it uses the `file://` scheme. Whatever you want delivered has to be placed inline in the block, which in a Python `@tool` handler means the `text` field:

```python
return {
    "content": [
        {
            "type": "resource",
            "resource": {
                "uri": "file:///tmp/report.md",
                "mimeType": "text/markdown",
                "text": "# Report\n...",
            },
        }
    ]
}
```

With this return value the SDK reads nothing from `file:///tmp/report.md`. The report's content is the string in `text`, so have the handler put the report's full Markdown there.